To let a Claude Managed Agents agent call code that runs in your own application, for example a weather lookup, you tell the agent what the tool is called, what it does, which inputs it takes and which permission policy governs it. Those four pieces map to `name`, `description`, `input_schema` and `permission_policy`, where the policy is written as an object with its own `type`:

```json
{
  "type": "custom",
  "name": "get_weather",
  "description": "Fetch current weather for a city.",
  "input_schema": {
    "type": "object",
    "properties": {
      "city": { "type": "string", "description": "City name" }
    },
    "required": ["city"]
  },
  "permission_policy": { "type": "auto" }
}
```

Placed in the agent's `tools` array and marked `"type": "custom"`, this object declares a custom tool.